Eight tools make up the set that one Claude marketplace entry offers for working with data from MeetGeek.ai, an AI-powered meeting assistant. Three of them have the word "meeting" in their names: `meetings`, `meetingDetails` and `teamMeetings`. The remaining five are `transcript`, `highlights`, `summary`, `insights` and `uploadRecording`. Together they form the tool list of the MeetGeek MCP Server.